A freelance consultant needs the actual before-and-after numbers from a recorded experiment, but the write-up has had its measured results removed. In the as-tool example run of anthropics/single-agent-loop-kit, the results files are left as the run produced them, and a script prints the comparison. From `examples/support-desk`, he runs:

```bash
python3 ../../skill/scripts/compare.py example-run/as-tool/results baseline v1
python3 ../../skill/scripts/compare.py example-run/as-tool/results baseline-t01-t10 v1-t01-t10
```

The first command compares the two full runs: `baseline`, the system as it started, and `v1`, in which the `diagnostics` subagent is called as a tool. The second passes different variant names, `baseline-t01-t10` and `v1-t01-t10`, and compares the four extra repetitions of tasks t01 and t10 that were run on each side before the decision.